**Making a remote MCP server available to a whole Claude organization**

To give Team or Enterprise members access to an unlisted Model Context Protocol (MCP) server, an Owner (or, on Enterprise, a member with a library-managing custom role) adds it as a custom connector after reviewing the security and privacy guidance:

1. Open claude.ai/admin-settings/connectors.
2. Choose **Add** or **Add connector**, then the custom option. Pick **Web** if Claude asks for the type.
3. Type the remote server URL, and click **Continue** when shown.
4. Confirm the name and sign-in method, add credentials, and leave **Detected** choices unless the server's documentation differs.
5. Click **Add**.

That page is **Organization settings > Connectors**.